**The Switch to org view link in Claude for Government**

**Switch to org view** is a link found at the bottom of every page in the Claude for Government tenant admin portal. A tenant administrator can use it to reach an organization's admin view, the place where that organization's users, seats, and settings are managed. The Organizations page offers a second way in, letting the tenant administrator open the admin view of any organization in the tenant.